**What's the URL to get all my memory stores? I tried it and want to make sure I'm not missing a header.**

In the Claude API, the List Memory Stores endpoint is `GET /v1/memory_stores`. It is a beta endpoint, and the documented requests opt in with this header:

```
anthropic-beta: agent-memory-2026-07-22
```

Against the first-party API, the full address is `https://api.anthropic.com/v1/memory_stores`. The example requests also carry `anthropic-version: 2026-10-21` along with credentials. If you are comparing your call with a working one, check that the method is GET, the path ends in `memory_stores`, and the beta value reads exactly `agent-memory-2026-07-22`.